**Why an idle SSH Code session can last 37 days past the retention period**

Background commands or queued messages that Claude Desktop on 3P knows about hold off deletion of an idle remote Code session, and so does being unable to end Claude Code. The usual new deadline is the `codeSessionRetentionDays` period plus 37 days; then that work is stopped or lost, while Claude Code itself might keep running. Work the app cannot see gets no such delay, because on a connected host the app begins by ending Claude Code that appears idle. This is how `codeSessionRetentionIncludeSshAndWsl` (version 18.19841.0 onward) behaves.